Three buckets are planned, so a developer at a sports-analytics company has sketched three key rings and three keys to match. Her product serves Claude to clubs through the `us`, `eu` and `global` regions (groups of endpoints) of Enterprise Frontier Safeguards (EFS) on Google Cloud, a beta feature that Google labels Preview. She has chosen to use her own encryption key, which is optional.

The sketch can shrink, because a single Cloud KMS key is allowed to serve several EFS regions. Pick a `LOCATION` that fits your data residency rules, and create the key ring and then the key there:

```bash
gcloud kms keyrings create KEY_RING \
  --project=KEY_PROJECT_ID --location=LOCATION

gcloud kms keys create KEY \
  --project=KEY_PROJECT_ID --keyring=KEY_RING --location=LOCATION \
  --purpose=encryption --protection-level=hsm
```

Access is still granted region by region: the EFS key service needs its roles on the key for each region that the key serves.